`tool_progress` heartbeat messages were extended to hooks in version 0.3.323 of the Claude Agent SDK for TypeScript. The SDK sends them periodically while a turn waits on long-running hooks. Their fields read differently from what the names suggest: `tool_name` holds the hook event, `tool_use_id` begins with `hook-`, and `parent_tool_use_id` may name no tool call, so an app should not assume that it matches one.